**Q: What are the ways to get Claude through AWS? I only know about Bedrock.**

Amazon Bedrock is one of three. Anthropic's "Claude on AWS" page lists two API options and one apps option:

1. **Claude Platform on AWS (API)** gives access to the complete Claude Platform on AWS.
2. **Claude on Amazon Bedrock (API)** offers frontier models inside the AWS security boundary.
3. **Claude Enterprise in AWS Marketplace (Apps)** puts Claude in employees' hands and is billed through AWS.

The first two are labeled Claude API and are for calling Claude from code. The third is labeled Claude Apps and is for employees who use Claude's products directly in their work.